A researcher studying debate clubs wants a separate sound track per speaker, yet some members join by telephone and never show up in her per-person files. The Zoom Windows Meeting SDK explains the gap. Its `IZoomSDKAudioRawDataDelegate` interface has two callbacks. `onOneWayAudioRawDataReceived` delivers one participant's audio, identified by `node_id`, and does not support telephone participants. `onMixedAudioRawDataReceived` delivers the combined meeting audio, which is what a listener in the meeting hears. The Zoom plugin's raw video capture guide overrides both:

```cpp
void onOneWayAudioRawDataReceived(AudioRawData* data_, uint32_t node_id) override {
    std::cout << "[AUDIO] Received audio from user: " << node_id << std::endl;
}

void onMixedAudioRawDataReceived(AudioRawData* data_) override {
    SavePCMData(data_);
}
```

Her per-speaker tracks come from the first callback and will exclude phone callers, while the second provides a single mix of the meeting.